A game developer notices an inconsistency. When Claude lists files by name, his generated build output shows up even though it's in `.gitignore`, yet a text search never finds anything inside those same files.

Claude Code's two search tools treat `.gitignore` in opposite ways. Glob, which matches file names, ignores it by default and returns gitignored files next to tracked ones. Grep, which searches contents, honors it and skips them. Both defaults can be worked around. To keep the build output out of Glob results, he sets this environment variable before starting Claude Code:

```bash
CLAUDE_CODE_GLOB_NO_IGNORE=false claude
```

When he does want Grep to look inside a particular generated file, Claude passes that file's path directly, and Grep searches it despite the ignore rule.